Five hours can pass between creating an agent session and ending it while only 90 minutes are charged as runtime, which comes to $0.12 USD (1.5 × $0.08). Claude Managed Agents gets that figure by counting, with millisecond precision, only the time in `running` status. The other three and a half hours add nothing if the session spent them `idle`, `rescheduling` or `terminated`. This charge is called session runtime, and Anthropic prices it at $0.08 USD per session-hour (on Amazon Bedrock, AWS does the billing instead).